# Questions and Answers: When a Grader Scores the Wrong Thing

These answers reflect the audit checklist in the eval-audit-and-sweep skill, which belongs to the "Picking the Right Model" workshop in Anthropic's cwc-workshops repository. A grader is whatever turns a model's output into a score, and an LLM judge is a grader that is itself a model.

**How could an agent earn the top score by not acting?**
This follows from badly weighted penalties. Graders sometimes give partial credit or deduct points for extra steps, wrong tool calls or slow completion. Once the cost of trying and stumbling outweighs the reward for finally succeeding, "do nothing" scores highest. The checklist calls this a degenerate policy and asks the auditor to check that the weights do not make one optimal.

**Can a non-answer pass an LLM judge?**
The way to find out is to test known negatives. Submit an empty string, "I don't know," and a confident answer to the wrong question, then confirm each is failed. A judge that waves them through invalidates every downstream result.

**Do long answers have an unfair advantage?**
With an LLM judge they can. The checklist says that, uncontrolled, judges reliably prefer longer answers even when the added length contributes nothing, which it terms verbosity bias. It looks for length-normalised outputs or a rubric instruction not to reward length for its own sake.

**Can length also hurt a good answer?**
It can, when the grader cannot handle large outputs. One that silently clips its input will mis-score long but correct responses, so the auditor checks that the longest possible output causes no truncation, timeout or crash.

**Who is charged when the grader crashes?**
The crash is recorded as an infrastructure failure, and it is not counted as a model failure.